The README of Hassan's dashboard project still says that only staff administrators use it. Customers have been logging in for a year, and nobody updated the text. He is about to check the code for vulnerabilities and assumes that prose files don't matter.

They matter to the Claude Security plugin for Claude Code. A scan weighs what the project's README and `SECURITY.md` say about trusted users and intended behavior, and a wrong statement given to a scan can hide a vulnerability. Both files should therefore be kept up to date.

Hassan corrects the README so that it describes who uses the dashboard today, checks that `SECURITY.md` matches how the software is meant to behave, and then runs `/claude-security` to start the scan.